**Relocating a desktop session without losing unsaved work**

Ingrid builds a budgeting tool with Claude Code in the desktop app, in a session running on her own computer. She wants that session to join the larger effort Claude already coordinates for her, but she has edits she hasn't committed.

Claude Code Projects (public beta) can take a local session in as a thread, a separate session doing one piece of a project's work. She opens the session's menu in the desktop app and chooses **Move to project** if it appears there or in the **Move** submenu. Enterprise plans don't have this option.

The app archives the original, so if the session has a Git worktree, Ingrid first takes care of keeping its uncommitted changes. The app can leave the original open if part of it couldn't be moved. Deleting the thread or the project later doesn't delete the original.